Claude Fable 5.2 and Claude Mythos 5.2 are equal in capabilities and are separated by availability. Claude Fable 5.2, with the ID `claude-fable-5-2`, is the most capable Anthropic model that is open to all customers. Claude Mythos 5.2, with the ID `claude-mythos-5-2`, can be used only by organizations that have been verified through Anthropic's verification programs, such as the Cyber Verification Program.